**Worked example: a popover menu in a React project**

A developer has a React application and a coding agent with the Modern Web Guidance plugin from the Claude marketplace. The plugin supplies a skill that retrieves current web best-practice guides. The developer types:

```
Add a popover menu using modern web APIs
```

**Retrieval comes first.** Before code is written, the skill searches for the latest best-practice guide that fits the request and retrieves it.

**The guidance favors the platform.** Modern Web Guidance steers the agent toward native browser APIs and modern standards. It leads away from legacy patterns and from dependencies that the task does not need.

**Fallbacks depend on the feature.** For the web features involved, the skill draws a distinction. Those that are "Baseline Widely available" need no fallbacks, while newer ones require progressive enhancement. It offers nuanced fallback recommendations in each case.

**The advice is fitted to React.** The guidance itself is framework-agnostic, meaning that it is not written for any single framework. The plugin adapts it to the developer's specific setup, which here is React.

Had the project used Vue or Angular, the same request would still be served. The plugin works across frameworks, including React, Vue and Angular, by adapting its framework-agnostic guidance to the setup at hand.